Three teams at a logistics firm each want their Claude Managed Agents (beta) sessions to run in separate, fresh sandboxes on their own infrastructure. One team has a Kubernetes cluster, one starts virtual machines from a shell script, and one has a scheduling service written in-house.

This sandbox-per-session pattern has three setups, which differ in who claims the work and who launches the sandbox:

- **Helm chart on Kubernetes:** Anthropic's dispatcher picks up work and starts one pod per session on the cluster. This suits the first team.
- **Spawn script:** The `ant` CLI claims the work and then calls a script you supply, which can launch a sandbox on any platform. The second team can adapt its existing script.
- **SDK poller:** Your code does both jobs, claiming work and launching the sandbox. The third team can build this into its scheduler.